To cope with 429 responses and transient 5xx errors from the Zoom REST API, a client should retry using exponential backoff with jitter and honor any retry headers that come back. Endpoints called at high volume belong behind queue or batch workers. Paged results should be handled through `next_page_token` wherever it applies. These recommendations form step four, including the "Minimal Retry Policy", of the REST API preflight runbook in the partner-built Zoom plugin from Anthropic's knowledge-work-plugins GitHub repository.